Leila has a spreadsheet of the controls her company set for Claude Desktop on its cloud provider, with an empty column titled "where this goes next." Most of those settings won't apply once users work in Claude Enterprise, so she needs new homes for them before the move.

Several rows have a clear answer:

- Telemetry and network egress of tasks move to the Claude Enterprise organization settings.
- For Code sessions, telemetry, SSH host limits, and session retention (`cleanupPeriodDays`) belong in Claude Code's managed settings, which are separate from Claude Desktop's configuration.
- Remote managed MCP servers get added as connectors.
- The Microsoft 365 connector needs no replacement, because it keeps working.

The SSH row deserves attention. Until Leila sets a host list in Claude Code's managed settings, Code sessions may connect to any host.